A company that builds a threat-detection tool on Claude is approved for Anthropic's Cyber Verification Program, and its Google Cloud project shows as Linked in the Verification Portal. The analysts still notice no change in their access.

One step probably remains. The Cyber Verification Program has access levels that an approved organization turns on for each linked AWS account or Google Cloud project, where linked means the organization has proved it administers the account. To turn them on, open the program's page in the portal and use **Access on linked accounts**.

Two things can slow this down. The portal can ask for billing details first, and a change can take some time to reach the account. The Claude Help Center's "What to do after you're approved" guidance says what each platform needs.